Samir, a photographer who codes on the side, notices that client payments raise his monthly figures but never appear in the per-category numbers. He copied the Finance Email Tracker, an example TypeScript listener from the UI State and Components Specification of the email-agent demo (anthropics/claude-agent-sdk-demos), and suspects a typo.

The example is written that way. An expense is pushed to `state.expenses` and raises its category's `total` and `count`. Income is pushed to `state.income` and leaves category totals alone. Both feed the monthly record:

```typescript
const month = classification.date.substring(0, 7);
// after adding the amount to .expenses or .income:
state.monthlyTotals[month].net =
  state.monthlyTotals[month].income - state.monthlyTotals[month].expenses;
```

The key is the first seven characters of the date, and `net` is recalculated as income minus expenses. Each stored item sets `source` to `email.messageId`, which lets Samir trace an entry back to its email.